**Q: With the user profile gone and the bucket detached, I'd assume the customer's bucket and key are leftovers they can tear down. Right?**

Not yet. Deleting an Enterprise Frontier Safeguards (EFS) customer's user profile on Claude Platform isn't a signal to discard anything. Have the customer keep three things: the bucket, any key, and Anthropic's access to both. The guidance titled "Change or stop using your bucket" describes how, and it's the one to point them to.

This holds even though archiving the linked workspace already detached the bucket. If the customer wants to remove Anthropic's access, your platform should talk to its Anthropic account team before they do it.